A developer at a veterinary clinic chain, Tomasz, has a tool that accepts a name and an email address. Calls sometimes arrive with additional keys that he never defined, and he wants such input refused.

His MCP server depends on v1 of `@modelcontextprotocol/sdk`, so the Node/TypeScript guide in the mcp-builder skill of anthropics/skills applies. That guide is intended only for projects already on v1 and points new servers to its v2 guide. It validates tool input at runtime with Zod schemas, and its instruction for this case is to call `.strict()` on the `z.object()` schema, which forbids extra fields:

```typescript
const CreateUserSchema = z.object({
  name: z.string()
    .min(1, "Name is required")
    .max(100, "Name must not exceed 100 characters"),
  email: z.string()
    .email("Invalid email format")
}).strict();  // Use .strict() to forbid extra fields
```

The call goes on the object schema itself, after the closing `})`, rather than on an individual field.